In her terminal, Mei's script prints the model name and folder just as intended. Yet the bar at the bottom of Claude Code shows nothing. Mei, a site reliability engineer, recently added a final check to the script, and that check fails in some folders and sets the script's exit code.

Claude Code's status line, the bar filled by the command in the `statusLine` setting, displays a script's output only after the script exits with code 0. Printing text is not sufficient. Two outcomes make the status line go blank: the script exits with a non-zero code, or it produces no output.

Mei should change the script so that it prints to stdout and finishes with code 0 in every folder. To see what is happening, she can run `claude --debug`, which logs the script's stderr on every status line invocation and its exit code on the first invocation in a session.